The notification reached a subtitle-editing studio's Go server, and the developer printed the whole body looking for a word like "approved". There was none, only identifiers and a timestamp.

That is how the event is built. On Claude Platform, `user_profile.program_status_updated` tells a platform that a customer's Enterprise Frontier Safeguards (EFS) status might have changed, and it carries no status. Finding the current value takes three steps. First, read `data.user_profile_id`, which names the customer's user profile. Next, retrieve that profile:

```
GET /v1/user_profiles/uprof_011CZkZCu8hGbp5mYRQgUmz9
```

Finally, read `programs.efs` from the response. The Go and C# SDKs name that field `Programs.Efs`, so the studio's Go handler takes the customer's status from there and stores what the retrieved profile reports.